**Two risky pairings at a car rental company**

A car rental company runs two agents. One reads customers' damage-dispute emails and checks bookings through shell commands that use a credential. The other browses the web for local events and then changes fleet records. In both, text written by outsiders sits next to real power.

Claude Managed Agents (beta) has a recommended remedy for each pairing.

For tickets, emails or uploads combined with `bash` and a credential, swap `bash` for a custom tool that does a single job, such as fetching one booking. The application runs custom tools. Where `bash` cannot be removed, set its permission policy to `always_ask` so that a person approves every call.

For webpages or search results combined with writing files or changing records, either disable `web_fetch` and `web_search` or limit them with `allowed_domains` to sites the company operates or trusts.